To have every required formatting element appear in Claude's answer, state those elements exactly in the prompt. A developer can do so in three forms: a JSON layout, an XML layout or a custom template. For a customer feedback task, that might mean naming the keys "sentiment", "key_issues" and "action_items". Anthropic's Claude Platform guidance on consistency calls this technique specifying the output format you want.